Claude Sonnet 5.6 reads from the prompt cache at half the rate of Claude Sonnet 5, although both have a base input price of $2 per million tokens. The read rate is a model-specific share of base input:

- **10%:** Claude Sonnet 5
- **5%:** Claude Sonnet 5.6, Claude Sonnet 5.5, Claude Opus 5.6, Claude Opus 5.5
- **2.5%:** Claude Fable 5.2, Claude Fable 5.1, Claude Mythos 5.2, Claude Mythos 5.1